**Our legal and compliance people live in Theta Lake. Can they look at Claude usage from there?**

They can, through Theta Lake's integration with the Claude Compliance API. The Compliance API is the interface that lets security and compliance platforms monitor Claude activity, and it is available to Claude Enterprise plans and Claude Platform customers.

The integration is meant for security, compliance, and legal teams that need visibility into how Claude is being used. It lets them apply three Theta Lake capabilities to that usage: Investigation, Analytics, and Regulatory Compliance. Conversation content is available through the API for Claude Enterprise but not for Claude Platform. Theta Lake supplies a setup guide.